To check whether a Model Context Protocol (MCP) feature is Deprecated or Removed, an implementer needs only one list. For a deprecated feature, that list shows the earliest removal, the migration path, the revision where deprecation began, and the Specification Enhancement Proposal (SEP) behind it. The list is the Deprecated registry, located at `docs/specification/draft/deprecated.mdx`.